Anthropic's changelog entry of Dec 21, 2026 is titled "Thinking summaries no longer stream on Claude Opus 5.6 and Claude Sonnet 5.6". It announced that these two models stopped streaming the summaries of Claude's thinking, so each summary now arrives all at once. The entry lists its account type as API, which means the change concerns API accounts.